At a real estate brokerage, an operations lead holds a spreadsheet of properties and needs a matching Canva design for them all, in the company's standard look. Building the designs one at a time would be slow.

The bulk-create skill of the Canva plugin for Claude generates designs in bulk from spreadsheet data using brand templates. The lead can ask for it with the example prompt from the plugin's listing: "Bulk create designs from this spreadsheet using my brand template". One condition needs checking first. The bulk-create skill requires a Canva Enterprise plan, so the brokerage has to be on that plan to use it. Like the rest of the plugin, the skill also depends on connecting to the Canva MCP server.